**Q: I interrupted a child thread in my Claude Managed Agents session, expecting the main agent to notice and carry on. It's just sitting there. Why?**

It never got a report. In Claude Managed Agents (beta), a child thread normally sends a report to the primary thread's agent when its turn ends. A child stopped by `user.interrupt` skips that report. While the primary thread's agent is waiting on that child, it doesn't begin a new turn until some other input reaches it. A `user.message` is one such input, and a report from a different thread is another. If no other thread is going to report, send a `user.message` to get the agent moving again.